The handler for a podcast-transcript summarizer crashes on its first real notification. The code looks in the incoming message for the job's name and configuration so that it can update a dashboard row, and those fields are missing.

Nothing is broken. A webhook event from Claude Managed Agents (beta, on the Claude API and Claude Platform on AWS) supplies only the event's `type` and `id`, never the full object. The handler should treat the delivery as a prompt: read which event happened and to which resource, then make a `GET` call for that object and update the dashboard from the response.

Two reasons lie behind the design. A delivery that is retried carries no copy of the object, so it cannot hand over stale data. And every delivery stays small. Deletion events are the exception to fetching, because no object remains.